**Handover note for a colleague back from leave (away mid-December 2025 to end of January 2026)**

Welcome back. Four things changed on Claude Platform while you were out, and each touches our library-catalog tools.

First, a deprecation notice. On December 19, 2025, Anthropic announced that the Claude Haiku 3.5 model was deprecated. Our subject-tagging script still names it, so I opened a ticket to move it.

Second, an actual retirement. Claude Opus 3, model ID `claude-3-opus-20240229`, was retired on January 5, 2026, and every request to it has returned an error since. Anthropic's recommended replacement was Claude Opus 4.5, described as significantly more intelligent at a third of the cost, and I switched the summarizer to it. The exception was for researchers, who could ask for ongoing API access to Claude Opus 3 through the External Researcher Access Program.

Third, the Claude Console has a new address. From January 12, 2026, `console.anthropic.com` redirected to `platform.claude.com` as part of the Claude brand consolidation. The redirect is automatic, so your bookmarks and the links in our wiki kept working.

Fourth, a parameter moved. Structured outputs, the feature that guarantees Claude's responses conform to a schema, left beta on the Claude API on January 29, 2026 and stopped requiring a beta header. In that release `output_format` moved to `output_config.format`. As existing beta users we were allowed to keep sending the beta header during the transition period, which is what the record extractor does for now. Please update it to the new location when you get a chance. Before reusing that change elsewhere, remember that structured outputs were still in beta on Amazon Bedrock and Microsoft Foundry as of that date.